# Five misconceptions about Claude API tools

**"Claude runs the function when it decides to use a tool."** The model never runs anything on its own. What it produces is a structured request. Your application's code, or Anthropic's servers, performs the operation, and the result flows back into the conversation.

**"Claude reads my tool's code to work out how to call it."** The implementation of a user-defined tool is never sent to Claude. It has the schema you supplied and the result you returned, and nothing else about the tool.

**"Anthropic hosts `bash`, since Anthropic defines it."** Anthropic publishes the schema, and your application does the executing. The same holds for all five Anthropic-schema tools: `memory` for scratchpad memory, `bash` for shell commands, `text_editor` for editing files, `computer` for controlling a desktop and `browser` for controlling a browser. Each call arrives as a `tool_use` block (Claude's request), your code carries it out, and you reply with a `tool_result` block (the output), just as you would for a tool that you defined yourself.

**"Every tool call needs a `tool_result` from me."** Only client-executed calls do. For the server-executed tools, `web_search`, `web_fetch`, `code_execution` and `tool_search`, Anthropic runs the code. You enable the tool in the request and never build a `tool_result` for it.

**"One request is enough for a tool call."** For client-executed tools, user-defined and Anthropic-schema alike, each call is a round trip, because the model can't run your code. Claude asks, your application executes and reports back, and Claude continues. Driving that loop is your application's job.